After pasting last year's figures into a forecast, a controller finds that some totals have stopped updating and costs carry the wrong sign. Anthropic's 3-statement-model skill (model-builder plugin, anthropics/financial-services repository) gives Claude five golden rules for data entry that address such mistakes. First, edit only input cells, and never overwrite a cell containing a formula unless intentionally replacing it. Second, when copying data, use Paste Values (Ctrl+Shift+V) to avoid overwriting formulas with source formatting. Third, verify whether the template uses thousands, millions or actual values before entering anything. Fourth, follow the template's existing sign convention, such as whether expenses appear as positive or negative. Fifth, check for circular references: if the template uses iterative calculations, make sure Enable Iterative Calculation is turned on.